The customer-inquiry-intake skill in Anthropic's Claude for Manufacturing plugin instructs Claude never to silently pick one of two conflicting values in a customer inquiry. It rules out choosing the later value, the stricter value, or the value in the more official-looking document. The choice belongs to the estimator. Downstream, the plugin's `quote-build` skill quotes against one of the values while naming the other explicitly.